The `k12-lesson-differentiation` skill in anthropics/k12-teacher-skills covers two ways a teacher can hand over a science lesson: uploading it (Scenario B) or linking it by URL (Scenario B2). Claude is told to read the file or fetch the URL first. It then confirms the grade level, Performance Expectation (PE), anchoring phenomenon, lesson structure and phases, and which science and engineering practices (SEPs) and crosscutting concepts (CCCs) are foregrounded. If the file is unreadable or the fetch fails, Claude must surface the error clearly, ask the teacher to re-share, paste or upload the lesson, and never silently fabricate one.